An independent researcher paying out of pocket wants to leave a long proof search running, but she fears a large bill or an exhausted plan. The README of Anthropic's math-proof plugin for Claude Code says a `/math-proof:siege` run takes dozens of sub-agent runs, and well over a hundred if all fourteen rounds run. On a subscription, it advises checking `/usage` before starting. With an API key, she can cap the spend by adding `--max-budget-usd <amount>` to the unattended `-p` command:

```
claude -p "/math-proof:siege problem.md" --model claude-opus-5-5 --effort high \
  --dangerously-skip-permissions --max-budget-usd <amount>
```

The run stops once that much has been spent, and giving the command again resumes it. Because the judge sub-agent runs model-written Python on her machine, `--dangerously-skip-permissions` belongs only in a disposable container or VM, as a non-root user.